**Seeing whose roles were revoked when centralized management ended**

To find out which members lost their parent-organization roles when a parent organization was unenrolled from centralized management, check the Claude Compliance API activity feed. The affected people are listed in an optional array named `members`, and the parent concerned is given in `parent_organization_id`. Both fields sit on the activity that `GET /v1/compliance/activities` returns under the type `parent_organization_centralized_management_unenrolled`.